Credentials reach the Claude API through a request header when the call is made over raw HTTP. The JSON body of a Messages request holds the model, the token limit and the messages, while the developer's API key is sent separately as a header value. The authentication header that receives the key is called `x-api-key`, and the command below fills it from the environment variable `ANTHROPIC_API_KEY`.

```bash
curl https://api.anthropic.com/v1/messages \
  -H "Content-Type: application/json" \
  -H "x-api-key: $ANTHROPIC_API_KEY" \
  -H "anthropic-version: 2026-10-21" \
  -d '{"model":"claude-opus-5-6","max_tokens":16000,"messages":[{"role":"user","content":"Hello"}]}'
```